A custom interface for an embedded Zoom meeting should wait until joining and starting are stable; until then, the default/full UI is the one to use. The exact wording is "Choose default/full UI first, then move to custom UI after stable join/start." That instruction comes from the Meeting SDK Web Component View preflight runbook in the Zoom plugin for Claude, which sits under `partner-built/zoom-plugin` in Anthropic's knowledge-work-plugins repository.